Date math in JQL, the query syntax for Jira issue search, covers both relative and absolute values. The jira-api skill in `anthropics/claude-tag-plugins` gives five sample forms. Three are relative offsets: `-1d`, `-1w` and `-4h`. Two are absolute: a plain date with hyphens, and a date with slashes plus a time of day, which is written in double quotes.

```
-1d
-1w
-4h
2025-06-01
"2025/06/01 14:30"
```